**Q: Writing test cases for a chatbot that picks a Claude model from whatever users type. What are the expected answers for the Sonnet 5 phrases?**

Version numbers resolve to three distinct IDs: Claude Sonnet 5 is `claude-sonnet-5`, Claude Sonnet 5.5 is `claude-sonnet-5-5`, and Claude Sonnet 5.6 is `claude-sonnet-5-6`. Descriptive wording goes to the last of these. That includes "balanced" and any attribute phrasing attached to Sonnet, such as latest, newest or cheapest.

```python
EXPECTED = {
    "sonnet 5": "claude-sonnet-5",
    "sonnet 5.5": "claude-sonnet-5-5",
    "sonnet 5.6": "claude-sonnet-5-6",
    "balanced": "claude-sonnet-5-6",
    "latest sonnet": "claude-sonnet-5-6",
    "newest sonnet": "claude-sonnet-5-6",
    "cheapest sonnet": "claude-sonnet-5-6",
}
```

Add a separate case for "cheap" without the word Sonnet, which resolves to Claude Haiku 5.5, `claude-haiku-5-5`.